A Windows administrator uses Claude Code's PowerShell tool for server scripts. He once found that `/env` had no effect on those commands, and lately he is asked to approve certain external commands whose arguments contain quoted text with spaces.

Both points trace to Claude Code 2.1.89, released April 1, 2026. From that version, `/env` applied to PowerShell tool commands; before it, only Bash was affected. He can therefore rely on `/env` for his PowerShell work.

The approval prompts are deliberate. On Windows, the PowerShell tool was changed to prompt instead of auto-allowing when an external-command argument contains both a double-quote and whitespace. This was a hardening measure against argument splitting in PowerShell 5.1, and it concerns arguments that have both characteristics together.